**Test suite question: can I assert that the event after `workflow_run.created` is always `workflow_run.status_running`?**

That assertion is too strict. In Claude Managed Agents (beta), sessions whose agent has dynamic workflows turned on report a run's creation and its start as two distinct events, and three things can break your test:

- The start can lag, so `workflow_run.status_running` may arrive a while after `workflow_run.created`.
- A run that is idle from the start might get `workflow_run.status_idle` first.
- After an interrupt, a status event might not follow `workflow_run.created` at all.

Outside the interrupt case, a status event does follow creation. A safer test accepts either status, allows for delay, and matches events on `workflow_run_id`, which all three include.